**Planning the afternoon for a security tooling team**

A company that builds a vulnerability-scanning product is scheduling its work for Anthropic's Cyber Verification Program. The lead developer's plan ends when the Google Cloud project shows the status **Linked** in the Verification Portal.

The plan needs one more line. For the Cyber Verification Program, on an AWS account or a Google Cloud project, linking leaves a further action: turn on program access for the linked account. The Linked cloud accounts page at https://platform.claude.com/docs/en/manage-claude/linked-cloud-accounts covers that step.

A complete sequence links the project from the organization that has the program or is applying for it, clicks **Verify**, follows any prompts, clicks **Done**, and then turns on program access.